A 65th domain in one list, a domain spelled with non-ASCII characters, and a path on a page-fetch domain all break the rules of one of the two Claude APIs that offer web domain restrictions. The cap of 64 covers each `allowed_domains` or `blocked_domains` list, and the path rule concerns domains listed for `web_fetch`. The Messages API does not set these limits. The API that does is Claude Managed Agents, where the feature is in Beta behind `managed-agents-2026-04-01`.